An Enterprise admin shouldn't expect data to vanish at the precise instant a retention period expires, since removal from Anthropic's back-end systems follows at some point after the period is over. Two exceptions match those for chat: Anthropic may hold on to content as required by law, or when its trust and safety systems have flagged it. This is how custom data retention behaves in the new unified Claude experience.